Two developers have argued for days in a pull request to a Model Context Protocol (MCP) SDK about how an error should be handled. Neither will move, and one suggests tagging every senior name they know.

The escalation matrix in SEP-2148, the MCP Contributor Ladder (a Specification Enhancement Proposal created 2026-01-15, Final status), says whom to ask, depending on where the technical disagreement arose:

| Where | First escalation | Second escalation | Timeline |
| - | - | - | - |
| Pull request | Maintainer in scope | Core Maintainer | 5 business days |
| Working Group (WG) | WG Lead | Core Maintainer | 5 business days |
| Interest Group (IG) | IG Facilitator | Core Maintainer | 5 business days |

Their dispute sits in a pull request, so it goes first to the Maintainer whose scope covers that code, and a Core Maintainer is the second stop.